**Avoiding a key that goes out twice from a TypeScript client**

Adding an `X-Api-Key` header by hand in the Anthropic TypeScript SDK v1 does not turn off the bearer token, so the Claude API key would also leave in `Authorization`. A second entry that sets `Authorization` to `null` stops that. This setup serves gateways that still read `X-Api-Key` after a move to API version `2026-10-21`. It doesn't reach the environment work poller or worker, which have their own key and omit both default headers from their own requests. Both entries belong in `defaultHeaders`:

```typescript
const client = new Anthropic({
  apiKey,
  defaultHeaders: { "X-Api-Key": apiKey, Authorization: null }
});
```